# How to gate `javascript_exec` and `file_upload` with `confirm`

This procedure applies to the beta browser toolset (`browser_toolset_20260801`) in the Anthropic TypeScript SDK, where a driver is your subclass of `BetaAbstractBrowserToolset20260801` and members are the individual browser tools.

1. **Turn the members on.** The `configs` option, shaped `{ <member>: { enabled: boolean } }`, switches members on or off. Without it, `file_upload`, `read_console`, `read_network` and `javascript_exec` stay off. Neither `javascript_exec` nor `file_upload` can be enabled unless you also pass a `confirm`.
2. **Let ungated members through.** `confirm` is a `(ctx) => boolean` that is asked before every call. Only `true` approves. Any other answer or an exception refuses, and throwing `ToolError` lets you word the refusal. With no `confirm`, nothing is asked.
3. **Handle an unknown page.** `ctx.tabURL` comes from the driver's last state report. It is `undefined` on the first call or for a tab the report does not list, which means the page is unknown, not empty. The page may also have moved since the report, and an approved call runs wherever the tab is by then.
4. **Escape what you display.** Show the member, the page and the input with invisible characters escaped, in `tabURL` too. The model may be relaying page content, and the approver has to read exactly what will run. `JSON.stringify` leaves non-ASCII characters untouched, so escape all of them.

```ts
import type { BetaConfirmContext } from '@anthropic-ai/sdk/helpers/beta/toolsets';

export async function confirm(ctx: BetaConfirmContext): Promise<boolean> {
  if (!['javascript_exec', 'file_upload'].includes(ctx.member)) return true;
  const escape = (ch: string) => `\\u{${ch.codePointAt(0)!.toString(16)}}`;
  const shown = (value: unknown) => JSON.stringify(value, null, 2).replace(/[^\n -~]/gu, escape);
  const page = ctx.tabURL ? shown(ctx.tabURL) : 'an unknown page';
  return askUser(`Allow ${ctx.member} on ${page}?\n${shown(ctx.input)}`);
}
```

`askUser` stands for your own way of asking a person.